The fast decision tree of the Meeting SDK macOS 5-Minute Preflight Runbook ends with a branch for random event behavior in a Zoom Meeting SDK macOS app. It points to event listeners, with two possible faults: they were attached multiple times, or they were detached too early. The runbook is a pre-debugging checklist in the partner-built Zoom plugin, published in the anthropics/knowledge-work-plugins GitHub repository.